**Handling a possible `auth.claude.com` fault**

`auth.claude.com` refreshes customers' OAuth tokens for Linked billing (Claude Platform OAuth, beta). A lost network connection, a `5xx` response, or a timeout can mean it has a fault. If one of these made you stop refreshing a customer:

1. Pause the refreshes of your other customers.
2. Refresh one customer.
3. Resume the rest only after that refresh returns new tokens.

If the test gets `invalid_grant`, try another customer. After anything else, keep the rest paused and handle that failure according to its type.